To interrupt a response from Claude in VS Code, look where the send arrow normally is in the Claude Code extension's prompt box, where you type messages. As long as Claude is working and nothing is typed there, the arrow changes into a different control. Clicking it ends the response, although background work that Claude launched may continue afterward. That control is labeled **Stop**.